**Q: We've got a real mix of paper in this deal: leases, loans, licenses going both ways. What categories does the claude-for-legal M&A diligence schema sort contracts into?**

Sorting happens in the `agreement_type` column of the "M&A Diligence — Standard" schema, the default column set in the corporate-legal plugin's tabular-review skill. It asks "What kind of agreement is this?" and offers 14 values:

```yaml
- id: agreement_type
  label: "Agreement Type"
  type: classify
  options: [msa, purchase_order, license_in, license_out, lease, services, supply, distribution, nda, joint_venture, loan, guaranty, employment, other]
  prompt: "What kind of agreement is this?"
```

Your leases and loans map to lease and loan, and the two license directions have separate values, license_in and license_out. The list ends with other, for a contract that fits none of the named categories.